Moving a Claude Opus 5.6 workload from the Claude API to Claude Models on Google Cloud leaves the model identifier unchanged, whether the offering is Google managed or Anthropic managed. Claude Platform on AWS and Microsoft Foundry list the same IDs as well. For Opus 5.6 the string is `claude-opus-5-6`. Claude Haiku 5.5 is `claude-haiku-5-5`, Claude Sonnet 5.6 is `claude-sonnet-5-6`, and Claude Fable 5.2 is `claude-fable-5-2`.